**Why the permission check for a custom tool lives in your code (Claude Managed Agents)**

Claude Managed Agents divides tools by who runs them. A custom tool is client-side: Anthropic never executes it, and your application does. The session reports the call as an `agent.custom_tool_use` event that holds the tool's inputs, your application does the work and replies with a `user.custom_tool_result` event, and the session moves on when every blocking call has been resolved. With async tools, the session can stay `running` while that happens.

Because execution happens on your side, the permission decision reaches you as data. The event's `evaluated_permission` field carries it, and your client acts on it:

- On `allow`, run the tool and return the result.
- On `ask`, send a `user.tool_confirmation` first. Run the tool only if your answer was an approval.
- For a denied call, run nothing and send no `user.custom_tool_result`.

Two platforms add a condition. On Amazon Bedrock and on a self-hosted Claude Managed Agents server, `agent.custom_tool_use` events have no `evaluated_permission` until at least one custom tool of the agent sets a `permission_policy`.

Teams working in Python, TypeScript or Go can hand much of this to the SDK's session tool runner, a component that runs custom tool calls for you. It passes over denied and closed calls, serves subagents, reconnects, and retries its sends. The SDK version matters: in an older SDK, the runner or the environment worker can run every call it receives, denied ones included. Install the latest SDK before giving the `auto` or `always_ask` policy to a tool that either of them serves.